**Q: Our product is called Fieldnotes. For the Linked billing app, is it "Claude for Fieldnotes" or "Fieldnotes for Claude"?**

Use "Fieldnotes for Claude". Customers read the app's name when they approve it, so it should open with your product's name, in the pattern of "Example Analytics for Claude".

"Claude for Fieldnotes" isn't allowed. An OAuth app for Linked billing (beta on the Claude API) can't have a name that starts with "Claude", "Anthropic", or a look-alike of either. The word "official" is also barred from standing next to either name, which rules out something like "Fieldnotes for official Claude". You enter the name when you create the app in the Claude Console.